**Installing Claude Desktop on our Windows machines takes several minutes. We silently drop traffic to DigiCert. Related?**

It can be. Windows contacts `ocsp.digicert.com`, `crl3.digicert.com`, and `crl4.digicert.com` over HTTP, port 80, to learn whether the certificates that signed Claude Desktop are revoked. A firewall that discards those connections without replying can stretch an install to several minutes.

Allow the hosts where you can. If they must stay blocked, change the rule so that it rejects connections immediately instead of dropping them. Blocking doesn't stop Claude Desktop on third-party (3P) from installing or running, but it has two costs: the revocation check is skipped, and shell commands in tasks can take longer to start.